**Questions and answers: follow-ups after Claude digitizes a recipe**

*Can Claude tell me why the recipe works, and not only what to do?*
Yes. In the same conversation, ask for the reasoning and science behind the steps. A sample request: "Explain the technique behind the sofrito base—why does the order of adding vegetables matter? What's happening chemically when I brown the rice first?"

*I want the wider story of the dish, with sources. What should I use?*
Use Research, the Claude feature that produces a comprehensive report with citations and goes deeper than Web Search. Claude can combine culinary databases, historical sources and recipes you have saved in connected tools into a single cited report.

*Where do I turn Research on, and what does it search?*
Open the (+) menu in the chat bar and enable it there. It pulls from the web and from all relevant connected tools.

*How long will I wait for the report?*
Most take 5 to 15 minutes. A complex investigation can run up to 45 minutes, and Claude does the searching in the background.

*Can the ingredients go straight onto my phone's grocery list?*
Claude for iOS can add shopping or to-do items directly to an existing list in the Reminders app. For example:

> I'm making this recipe this week. Create a shopping list with all the ingredients I need, organized by store section, and add the items to my grocery list in my Reminders app. Then, add a reminder to go to the grocery store after work.